An API reseller begins labeling traffic by buyer on a weekday afternoon. One buyer, who runs long coding conversations, finds that chats started that morning continue without their earlier reasoning.

The label is the ID of a Claude API user profile, a record for one end customer. A company that buys API access gets a profile with `access_type` set to `passthrough`. Switching to or from a `passthrough` ID partway through a conversation, whether the other side is a different ID or no ID, can make the conversation lose its earlier thinking blocks, which hold Claude's prior reasoning. The API can drop them, and token counts can omit them as well.

This is expected in conversations already running when the reseller first sends the ID, and the reseller should send it anyway. From then on, every request in a conversation, including token counting, should carry the same `passthrough` ID.